Tevita runs the fundraising for a church choir. While looking for grants with his AI, he spots a closing date that differs from the one on the funder's own website, and he notices that a small local trust he knows of does not appear at all. He would like to pass both points on, but he worries that a mistake of his own could spoil the information for others.

Community Funding NZ, All Too Human's plugin for New Zealand community grant funders, has feedback tools for this. They let a user report how an application went, suggest a funder that is missing, or flag a detail that is wrong. Tevita can flag the date and suggest the trust now, then report the result of the choir's application later. Everything submitted is reviewed by a person before it changes anything, so his feedback does not alter the database by itself.